**Q: Clay only offers Claude to customers and doesn't use it in-house, right?**

Clay uses it in-house as well. Anthropic's case study on the sales outreach platform lists several internal use cases, one of which is market landscape categorization. The workflow had three stages. Clay parsed Slack messages for URLs of various relevant tools, then scraped information about those tools with Claygent, its AI research agent. Claude then categorized the scraped information into a Notion database. The case study also lists automated data collection and the tagging of feedback for product analysis among Clay's internal uses of Claude.